**Q: Of everything the regulatory-legal interview asks me, what's the one setting I should really expect to adjust?**

The materiality threshold. It is the filter that determines whether a regulatory development reaches you immediately, waits for the weekly digest, or is left out. The cold-start-interview skill of the regulatory-legal plugin, in Anthropic's claude-for-legal repository, singles it out when presenting the finished setup: "The threshold is the part to tune — too tight and you miss things, too loose and you stop reading the digests." Errors in either direction therefore have a cost, missed developments on one side and ignored digests on the other.